**New to MCP governance here. What does a proposal to amend it have to include before it can be voted on?**

SEP-2085 (created 2025-12-05) sets four requirements for amending the Model Context Protocol governance structure. A proposal must:

1. Be submitted in writing, with a clear rationale for the change.
2. Contain specific language describing how existing governance provisions would be modified.
3. Allow a comment period of at least five days before voting.
4. Be decided by a recorded vote of the Core Maintainers.

Only a Lead Maintainer can make the proposal, and it needs approval from two-thirds of all Core Maintainers. SEP-2085 is Final and doesn't reflect later changes.